At a manufacturing plant, office laptops can reach only addresses that the network team has approved. Yusuf maintains that list. A ticket arrives asking him to "open whatever Claude needs for BigQuery" before the rollout next week, with no hostnames attached.

The plant deploys Claude Desktop on third-party inference and is adding Google's BigQuery MCP server, the remote server through which Claude works with BigQuery data. The device talks to Google directly in this setup, so the laptops themselves must be able to reach Google. Yusuf allows outbound HTTPS from users' devices to three hosts:

```
bigquery.googleapis.com
accounts.google.com
oauth2.googleapis.com
```

The first hosts the server at `https://bigquery.googleapis.com/mcp`, and the second is the authorization server named in the BigQuery entry. All three are required on every device that uses the BigQuery server.